Claude Cowork offers dictation, which converts speech to text so that prompts can be spoken, but it does not offer voice mode, the two-way feature where Claude speaks back. The new Claude experience is different. There, voice mode is usable in any conversation, and that includes conversations in which Claude is busy working on a task.